Zero data retention (ZDR) does not cover multiagent orchestration in Claude Managed Agents (beta), the feature that lets one agent coordinate with others. The single exception is self-hosted Managed Agents under Legacy ZDR. Sessions are stateful resources, and their transcripts persist until you delete them. The feature is not eligible for HIPAA either, a status shared by all Managed Agents sub-features. These data handling terms apply to three endpoints: `/v1/agents`, `/v1/sessions` and `/v1/environments`.